The **Check for updates on releases.claude.com** switch, found on the Config page in Claude for Government, is for networks that block one of Claude Desktop's update feed hosts. On macOS and Windows, while automatic updates are on, an agency must allow the hosts listed under Auto-updates in Required egress paths. If the network blocks an update feed host on that list, the agency allows `releases.claude.com` in its place, and a tenant administrator or organization owner turns the switch on.